A Google Cloud Storage bucket has been added for a garden-center's planting-calendar bot, and the project manager asks what remains before it's in service. The developer wants to read progress straight off the Claude Console.

Customer-owned storage for Enterprise Frontier Safeguards (EFS), a beta feature, has three statuses that answer this, and they mean the same for Amazon S3 and Google Cloud Storage buckets. **Needs setup** means the **Test setup** step hasn't passed. **Ready** means **Test setup** passed and no workspace uses the bucket. **Active** means a workspace is set to use it.

So a bucket at **Needs setup** still has to pass **Test setup**, and one at **Ready** still has to be selected for a workspace. Anthropic checks the bucket before a workspace first uses it. The developer finds the status on the Data retention page, with **Organization** selected at the top, under **Storage destinations**.